Shaping and reading model output changes in three ways between Claude Opus 4.5 or earlier and Claude Fable 5.2 on the Messages API. Guidance once given by prefilling the assistant turn moves into the system prompt. Tool input should go through a standard JSON parser. A requested output format leaves `output_format` for `output_config.format`, written `output_config.format_` in Ruby, `outputConfig.format` in Java and PHP, and `OutputConfig.Format` in C# and Go. The exception is an organization with customer-managed encryption keys, which omits both and checks the JSON itself.